**Q: Claude Tag only replies when somebody types @Claude, doesn't it?**

Not necessarily. You can allow Claude Tag to be more proactive in any Slack channel you choose, where it reads along and steps in to help when needed. Anthropic's data team reported a result from this setup in its August 13, 2026 article: in one of its data channels over the previous month, Claude Tag answered more than 75% of the questions people posted, typically within a minute or two, even without being called. That figure comes from a single Anthropic channel over one month.